**I assumed the context editing strategies in a Claude API request could be listed in any order. Is that right?**

No, order matters when you use both. Context editing clears older content automatically, and it has one strategy for thinking blocks (`clear_thinking_20251015`) and one for old tool results (`clear_tool_uses_20250919`). When they share the `edits` list of `context_management`, the thinking entry must come first. In the Python SDK:

```python
context_management={
    "edits": [
        {"type": "clear_thinking_20251015",
         "keep": {"type": "thinking_turns", "value": 1}},
        {"type": "clear_tool_uses_20250919",
         "trigger": {"type": "input_tokens", "value": 35000},
         "keep": {"type": "tool_uses", "value": 5}}
    ]
}
```

The Claude Cookbook tutorial for Claude Sonnet 4.6 (May 22, 2025) also required extended thinking to be enabled for the thinking strategy, and the beta flag `context-management-2025-06-27` on the request.